**Q: Which user-story errors does the write-spec skill call out?**

Anthropic's `write-spec` skill, in the product-management plugin, lists five common mistakes. A story can be too vague: "As a user, I want the product to be faster" doesn't say what should be faster. It can prescribe a solution, as in "As a user, I want a dropdown menu", which names a UI widget instead of the need. It can state no benefit, like "As a user, I want to click a button". It can be too large: "As a user, I want to manage my team" should be broken into specific capabilities. Or it can have an internal focus. "As the engineering team, we want to refactor the database" is a task, not a user story.